# Four ratings and what each one conceals

The Compliance API's Security posture endpoint, `GET /v1/compliance/organizations/{organization_id}/security_posture`, returns one entry for most of an organization's security controls. Every entry carries a `rating` (the coarse result) and a `status` (the reason for it). The response contains no score and no tallies, so any number comes from counting entries, and a count by `rating` alone merges cases that differ.

**`passed`** does not always mean that a check succeeded. A control lands here whenever an accepted risk is in effect, meaning that a person attested to it with the value Accepted risk. The statuses `failed_check_accepted_risk` and `attested_accepted_risk` identify these entries.

**`failed`** covers more than bad settings. It holds controls that someone attested as Failed (`control_failed`). It also holds automatic checks that fail while a Completed attestation is in effect, a case that the Security posture page displays as Passed.

**`not_attested`** includes entries with the status `attestation_not_enabled`, where nobody can attest. The page labels those Descriptive and leaves them uncounted.

**`descriptive`** can hide a control whose setting could not be read. The status `not_evaluated` reveals it.

The page's summary line uses two numbers. The passed number is the count of entries rated `passed`. The total is the count of entries rated `passed`, `failed` or `not_attested`, minus those with `attestation_not_enabled`. An entry rated `descriptive` adds to neither.

Subtotals are harder to match. The page arranges controls by product, while the response offers only `section`, with values such as `identity_access`. Because the page does not form its groups from sections alone, a tally per `section` is valid but produces rows unlike the page's, and the product groups cannot be reconstructed.